`/firetiger:instrument` adds OpenTelemetry instrumentation to a project. It is one of the six slash commands in the Firetiger plugin for Claude Code, and it works with Node.js, Python, Go or Rust projects. The command relies on framework-specific templates, and it manages credentials automatically while it instruments the code.

```
/firetiger:instrument
```